**Q: What are the top-level fields in the Compliance API's effective organization settings response? I'm also unsure whether the org ID has the `org_` prefix I see elsewhere.**

There are four: `type`, `organization_id`, `settings`, and `api_keys`. The `type` value is `effective_organization_settings`. With the two arrays emptied for brevity, the envelope looks like this:

```json
{
  "type": "effective_organization_settings",
  "organization_id": "91012d09-e48b-438e-a489-1bebfd8fa6f9",
  "settings": [],
  "api_keys": []
}
```

The ID has no prefix here. In this response, `organization_id` is the bare UUID, identical to the `uuid` field that the organizations list returns. Activity Feed, chat, and project records also have a field named `organization_id`, but theirs holds the `org_`-prefixed form, so the two values will not match in a direct string comparison.